The developer of a server log investigation bot wants Claude to fetch logs from several machines and report only the lines showing a crash. She wonders where all the raw log text ends up if Claude writes code to do the fetching.

Programmatic tool calling on the Claude API keeps that text out of Claude's context. Claude writes a script that runs in the code execution container, and each tool call follows a fixed sequence. When the script invokes the log-fetching tool, the container pauses. The call executes, and its result goes back to the running code, not to Claude's context. The script then processes the result with normal control flow, for example keeping the crash lines and moving on to the next machine.

Only the script's final output returns to Claude, so the model reads the short crash summary and never the intermediate logs.